An architect at a logistics company has a nightly Zoom usage report that must run the same way every time. Leadership also wants an AI assistant that can work with Zoom data. He needs to know if these are one project or two.

The `zoom-general` skill, in the partner-built Zoom plugin for Claude in Anthropic's knowledge-work-plugins repository, gives four routes:

- Deterministic automation, configuration or reporting with explicit request control goes to `zoom-rest-api`.
- AI-driven tool workflows (AI Companion/agents) over Zoom data go to `zoom-mcp`.
- AI-driven Whiteboard workflows over Zoom Whiteboard MCP go to `zoom-mcp/whiteboard`.
- Enterprise AI systems with a stable API core plus an AI tool layer use `zoom-rest-api` together with `zoom-mcp`.

His case fits the fourth route. The skill's reasoning is that APIs run core system actions while MCP exposes curated AI tools and context, and it warns against replacing deterministic backend APIs with MCP-only routing.